Post SMS message, the Zoom Phone API for posting a text message, is the only API associated with either SMS write scope among Zoom's classic OAuth scopes. The Zoom plugin for Claude, in Anthropic's knowledge-work-plugins GitHub repository, shows this in its `classic-scopes.md` file. For viewing and managing your own Zoom Phone SMS information the scope is `phone_sms:write`, and for doing so across all users it is `phone_sms:write:admin`.